Requests that read mostly from the cache can be rejected in a Claude API workspace even though the organization's limit has room left. One cause is a workspace limit of type `input_tokens_per_minute`, which counts cache reads toward its total. Such a limit, like one of type `input_tokens_per_minute_cache_aware`, is enforced in addition to the organization's limit, not instead of it. Both types are set through Set Workspace Rate Limits, `POST /v1/organizations/workspaces/{workspace_id}/rate_limits/{rate_limit_id}`.